**How to estimate the cost of a Claude agent loop**

These steps apply to an agent built on the Claude API, with an extra step for Managed Agents. An agent loop is the repeated cycle in which the model calls tools, receives results and continues.

1. **Measure depth.** Work out from the code how many turns a task runs.

2. **Track tool results.** Check whether bulky results pile up in the context across those turns. Depth and accumulation are read together, because the first tells you how long the second has to grow.

3. **Count the tool schemas.** Tally the tokens spent on tool definitions, then ask of each request type whether it needs every tool it is given.

4. **Inspect caching.** See whether the requests carry `cache_control` breakpoints for prompt caching. Then read `cache_read_input_tokens` and `cache_creation_input_tokens` from real responses, since those fields report what actually happens.

5. **On Managed Agents, look for dynamic workflows.** Determine whether the agent starts workflow runs. If it does, the agent writes a workflow, that workflow starts the run's agents, and those agents spend tokens. Read the workflow before you edit the agent or the application code. Reading it is a paid model call, so get approval for the spend first.

6. **Ask who is waiting.** Establish whether a person waits on every response or whether part of the work can be batched.

The result is a short profile covering turns, accumulation, schema tokens, cache behavior, workflow-started agents and batchable share. Label it as an estimate when you report it, so that it cannot be mistaken for a measurement.